**Q: Quick sanity check before I deploy: which cloud platforms let me reuse the `anthropic-beta` header exactly as I send it to the Claude API?**

These four take beta names in the `anthropic-beta` header, just as the Claude API does:

- Claude Platform on AWS
- Claude in Microsoft Foundry
- Claude Models on Google Cloud (Anthropic managed)
- Claude Models on Google Cloud (Google managed)

For more than one beta, send a single header with comma-separated names, such as `anthropic-beta: feature1,feature2,feature3`. The single header matters because the Google managed offering reads only one `anthropic-beta` header and ignores any others, which leaves the betas in those extra headers inactive. Also remember that a platform may not accept every beta.